**`event.name` and `event.input` on custom tool calls**

`event.name` and `event.input` describe the call carried by an `agent.custom_tool_use` event in a Claude Managed Agents stream. The former says which custom tool the agent wants, and the latter holds the arguments, which `json.dumps` can turn into a string.

```python
import json

if event.type == "agent.custom_tool_use":
    print(f"\nCustom tool call: {event.name}")
    print(f"Input: {json.dumps(event.input)}")
```

Printing these values in Python doesn't settle whether to execute the tool; the event's `evaluated_permission` field governs that.